**Post-incident review: the dashboard showed a credential that did not exist**

**Context.** Our provisioning job configures Claude Tag Bundles through the Claude Tag API (beta, Claude Enterprise only). A dashboard rebuilds each Bundle's contents from Activity Feed events, grouping them by `profile_id`. That field holds the Bundle's `id` on these `ccr_agent_proxy_` events, except for some replaced secrets.

**What happened.** Two requests returned `503`: one adding a credential and one changing plugins.

For the first, the dashboard displayed a new credential. A credential addition normally records `ccr_agent_proxy_credential_created`, with the credential's `id` in `credential_id`, together with `ccr_agent_proxy_rule_created`, with the same `id` in `injected_credential_id`. Events were present, yet the Bundle's credential list had no such credential.

For the second, the plugin list had changed, but we found no `ccr_agent_proxy_profile_updated`, the event recorded when a Bundle's instructions, repositories, or plugins change.

**Ruled out.** The feed records Claude Tag changes only while the Compliance API is on, and records nothing from before it was first turned on. It was on throughout, so that did not explain the missing plugin event.

**Cause.** After a `503` on a Bundle change, the feed might not match what was stored. Credential and domain entry requests can record events even if nothing was stored. Plugin requests might record no event. Repository requests can record an event with an empty list of repository changes.

**Actions.**

- On any `503`, the job now reads the affected part of the Bundle: repository lists, plugin list, credential list, or domain entries.
- The dashboard now handles deletions as a pair too: `ccr_agent_proxy_credential_deleted` (`credential_id`) and `ccr_agent_proxy_rule_deleted`, which carries the credential's `id` in `cascade_trigger_credential_id` when the deletion was made with the API.